**Catching up on a backlog of months**

After a busy winter, Siobhan, who owns a veterinary clinic, has several months of bank statements that were never checked against the books. She assumes she must hand Claude January, wait for it to finish, then hand over February, and so on.

Cowork, a workspace in Claude, doesn't need that one-at-a-time routine. For someone catching up on several months of reconciliation, Claude can coordinate parallel workstreams, meaning that it works on more than one month at once. It can analyze January while also working on February, for example.

Siobhan gives Cowork access to the folder holding the statements and her chart of accounts (the list of accounts in her books) by selecting **Work in a folder** in the chat bar. Then she asks Claude to reconcile all the outstanding months and work through them in parallel.